`invalid_request_error` is the error type that the Claude Tag API (beta, Claude Enterprise organizations only) can return when a Slack channel setup request names a model that the organization isn't offered:

```json
{
  "type": "error",
  "error": {
    "type": "invalid_request_error",
    "message": "settings.model: must be a model the organization is offered",
    "details": {
      "error_code": "slack_channel_set_up_settings_refused",
      "slack_channel_id": "slch_011CZkZmRt4vNq8sHbYw2KdX"
    }
  },
  "request_id": "req_018EeWyXxfu5pfWkrYcMdjWG"
}
```

The `details` object gives the error code and the ID of the channel that was set up. That channel stays set up with nothing stored.